A language-learning company's old build tool adds `charset=UTF-16` to the headers of every request it sends. Its plugin uploads are rejected with `400`.

In the Plugins API for Claude Enterprise, this produces the code `unsupported_charset` in `error.details.error_code`. It applies to uploads and to `validate_archive` requests, which validate marketplace content. The trigger is a `Content-Type` header naming any charset besides these three:

- UTF-8
- ISO-8859-1
- US-ASCII

UTF-16 is outside the list, so the request fails. The developer has two ways to correct the build tool: drop the charset from `Content-Type` completely, or name one of the three accepted values. The same correction applies whether the tool is uploading a plugin or validating an archive.